## Making a stored refresh token stop working

A refresh token that Claude Code stored for in-app Workforce Identity or Entra ID sign-in, under Enterprise Admin Console settings, stops working when the developer's sessions are revoked at the identity provider or in Microsoft Entra ID. Signing out in the terminal isn't a substitute, because it removes the in-app sign-in from the computer without revoking anything at either service. In-app Google sign-in is the one case where signing out also revokes, at Google. The command that signs the developer out is `claude auth logout`.